`"default"` in the `fallbacks` field can end in an unretried refusal under server-side fallback, a Claude API beta (`server-side-fallback-2026-07-01`). The refusal's category might have no recommended model that the caller can access.

```json
"fallbacks": "default"
```

If the requested model has permitted fallback models, try replacing this string with a list of entries that names them.